`processed_at` is a field on events of the Claude Managed Agents session stream. It holds an ISO 8601 timestamp, and it is set when the event finishes processing. In the TypeScript SDK a client reads it as `event.processed_at` while iterating over the stream returned by `client.beta.sessions.events.stream(session.id)`.